**Q: Checking an assumption about the Azure MCP Server plugin for Claude: its tools are split across several servers, one per Azure service, right?**

No, the listing describes the opposite arrangement. The Claude marketplace page for Azure MCP Server says "All Azure MCP tools in a single server," meaning the Azure tools are gathered in one server. MCP is the Model Context Protocol, and the listing states that the Azure MCP Server implements the MCP specification, linking to modelcontextprotocol.io for it. The stated purpose of following that specification is, in the listing's words, "to create a seamless connection between AI agents and Azure services." The word "seamless" is the listing's own characterization of the connection. By that description, a single server is the link between an AI agent and Azure services.